**Q: I made a hookify rule and nothing happens when it should fire. Do I need to restart something?**

A restart is not needed, because hookify rules should work immediately. For a rule that does not trigger, the README of Anthropic's hookify plugin advises these checks:

1. Confirm that the rule file exists in the `.claude/` directory of the project root, not in the plugin directory.
2. Verify that the frontmatter has `enabled: true`.
3. Test the regex pattern separately.
4. Run `/hookify:list` to see whether the rule is loaded.

The frontmatter is the YAML block at the top of the rule's `.local.md` file, where settings such as `name`, `enabled`, `event` and `pattern` go.